**`clear_tool_uses_20250919` is rejected on message threads**

`clear_tool_uses_20250919` is a context editing type that can't be combined with message threads, the beta Claude Messages API feature enabled by the `thread` parameter. Using both in one request returns a 400 error. The other edit, `clear_thinking_20251015`, is accepted solely with `keep: "all"`. Giving `keep` any other value causes the 400 error, and so does leaving `keep` out. Threads support no context editing beyond that one form.